A homework-help site written in Ruby sometimes gets a request that Claude declines. To detect this, the developer searches the reply text for phrases like "I can't help", which misses some cases and wrongly flags others.

The Claude API reports a refusal in structured form. In the Anthropic Ruby SDK, a refused message has `stop_reason` equal to the symbol `:refusal`, and the response then includes `stop_details`, an object with a `category` and an `explanation`. Compare against the symbol, check that `stop_details` is present, and read the two fields:

```ruby
if message.stop_reason == :refusal && message.stop_details
  puts "Category: #{message.stop_details.category}"
  puts "Explanation: #{message.stop_details.explanation}"
end
```

Here `message` is the value returned by `client.messages.create`. The site can drop the phrase matching and branch on this condition to log the refusal or show the student a suitable notice.